# Code Review: An Athlete Meal Plan Prompt for Claude

This review covers the improved meal planning prompt from the course Claude with Google Cloud's Vertex AI. The prompt under review reads:

```
Generate a one-day meal plan for an athlete that meets their dietary restrictions.

- Height: {prompt_inputs["height"]}
- Weight: {prompt_inputs["weight"]}
- Goal: {prompt_inputs["goal"]}
- Dietary restrictions: {prompt_inputs["restrictions"]}

Guidelines:
1. Include accurate daily calorie amount
2. Show protein, fat, and carb amounts
3. Specify when to eat each meal
4. Use only foods that fit restrictions
5. List all portion sizes in grams
6. Keep budget-friendly if mentioned
```

**Structure.** The prompt has three parts. A single sentence states the task. Four bullet lines then interpolate the athlete's height, weight, goal and restrictions from `prompt_inputs`. A numbered list headed `Guidelines:` closes it.

**The guidelines.** These six items are quality guidelines, meaning a list of qualities that the output should have. Items 1 and 2 ask for nutrition numbers, item 3 asks for meal timing, item 4 limits the foods to those the athlete's restrictions allow, and item 5 fixes the unit for portions. Item 6 is conditional, since it applies only if a budget is mentioned.

**Measured effect.** In the course's testing, the evaluation score of the meal planning prompt rose from 3.92 to 7.86 once the guidelines were added. The score more than doubled.

**Reviewer's note.** The pattern carries over to other work. A list of quality guidelines suits almost any prompt written for Claude, and it acts as the baseline for consistent, useful output.